**Inspecting or stopping a tool call before it runs**

Sometimes an application must look at a tool call that Claude requested and record it, change it, or refuse it, for example to stop a dangerous command. In the Claude Agent SDK, that auditing, transforming, and blocking ahead of execution belongs to hooks, callbacks such as `PreToolUse` that run in the application process and consume none of the agent's context. For stricter control over an agent, use them together with permissions, the feature that restricts tool access.